**I lost my org admin role last week, and now even `terraform destroy` won't touch our service accounts. How do we get unstuck?**

Your login may still hold `org:admin`, but without the admin role the Claude API returns "not found" for service accounts, workspace service accounts and federation resources. A federation profile or login that lacks `org:admin` gets the same reply. For resources it already manages, the Anthropic Terraform provider then can't determine whether they still exist. `terraform plan`, `terraform apply` and `terraform destroy` all stop with an error such as "Cannot tell whether the resource exists", and the resources stay in state.

Give the provider block that manages them a credential with `org:admin`, whose user or service account has the admin organization role. Then run the command again.